**Q: I assumed Claude Desktop copies my AWS keys to the remote machine when I open an SSH session on Bedrock. Is that what happens?**

Not with a named AWS profile. Your device's AWS credentials stay on the device. From the profile, Claude Desktop passes the SSH host only the profile's name and the folder that holds the AWS files. The Claude Code engine then signs in using the host's own profile of that name, in the AWS Region that your Claude Desktop configuration sets.

Some configuration still travels to the host: your `inferenceCustomHeaders`, and your telemetry collector's endpoint and headers. This behavior applies to SSH remote sessions on Amazon Bedrock with Claude Desktop 7.37095.0 or later and a Linux or macOS host.